A finance student preparing a class presentation needs to know which companies belong to a stock market benchmark and how industries are divided into broader and narrower groups. She asks a teaching assistant whether any Claude add-on has tools for that.

The assistant points her to the Aiera plugin in the Claude marketplace, which gives access to Aiera's financial data APIs. Three of its tools concern indexes and sectors:

```
get_available_indexes
get_index_constituents
get_sectors_and_subsectors
```

The first two match her benchmark question, since an index is such a benchmark and its constituents are its members. One tool is named for the indexes that are available, and the other for an index's constituents. The third, `get_sectors_and_subsectors`, matches her question about industry groupings and names both levels, the sector and the subsector beneath it.